An IT manager at a furniture manufacturer is writing an onboarding guide for the company's desktop AI assistant. One line is still blank: whose rules apply to a conversation after it leaves an employee's laptop?

The company runs Claude Desktop on third-party (3P), a deployment mode that routes all model inference through a provider the organization configures. In this mode there is no single answer, because handling at the inference endpoint depends on the provider. With Google Cloud's Agent Platform, Google Cloud governs data handling. With Amazon Bedrock, Amazon Bedrock governs it. She checks which provider the configuration points to and links that provider's data governance or data protection documentation.

One exception applies on Google Cloud's Agent Platform: turning on data sharing for a Claude model gives Anthropic access to users' prompts to that model and to its responses.